# Decision guide: where a credential's value lives with the self-hosted Agent Proxy

Claude Code's self-hosted Agent Proxy adds credentials to sessions' requests. A value can come from your organization's settings on claude.ai, or from the proxy's side through a secret reference, meaning the credential holds only `secret:<id>` and the id names an entry in the proxy's secrets file.

**You're content to save values in your organization's settings.** No change is needed. The proxy accepts by default the secrets and tokens that Anthropic sends from those saved credentials.

**Your values are in AWS Secrets Manager or Google Cloud Secret Manager.** The proxy reads both itself. For `aws-secretsmanager:` material it needs an AWS identity, which it locates the way the AWS SDK does. Sources include EKS Pod Identity, an IAM role for its service account, an ECS task role, the EC2 instance profile, or `AWS_*` environment variables set for it. Never hand the proxy's account a person's sign-in or access keys. A profile built on IAM Identity Center, `aws login`, or `credential_process` is refused.

**Your values are in some other secret manager.** On a VM, write a root script that copies each secret into a file, and name each file with `file:` in the secrets file. In Kubernetes, use your own sync in place of the script.

**You want the proxy to reject values saved in your organization's settings.** Add this to the proxy's environment:

```bash
SELF_HOSTED_AGENT_PROXY_ACCEPT_INLINE_SECRETS=false
```

The proxy then refuses any such secret or token it's sent, while credentials using secret references keep working. It continues to get the Anthropic tokens it keeps, which are the runner and session tokens that the Anthropic API accepts directly. Whatever you save in your organization's settings is still stored by Anthropic.